Amara has gone through her network settings twice and found no gateway or proxy between Claude Code and her cloud provider. Still, every new session shows: `We're changing auto mode to no longer charge for classifier requests in Claude Code. However, this session isn't eligible.`

The notice comes from auto mode, where a classifier checks actions before they run, and it means the server's checks aren't reaching her session. When it keeps appearing with no gateway or proxy in the path, the likely cause is that server-side checks haven't reached her platform, region, or credential yet. Whether a platform or region performs them depends on that platform's rollout.

To confirm, Amara can contact support or her company's admin, or report it with `/feedback` in Claude Code.